**Thin reasoning in a latency-bound application**

Some applications must stay at `low` effort for speed yet still face problems that take several steps. For Claude Sonnet 5, a prompt line such as the following addresses that case:

```text
This task involves multistep reasoning. Think carefully through the problem before responding.
```

Without the latency constraint, the better first move is different: set the effort parameter to `high` or `xhigh`. Increasing effort is likewise the first lever for a hard workload that under-thinks at `medium`.